# Reading a cost experiment critically: an exercise in interpretation

Headline totals can mislead. This exercise uses Anthropic's August 2026 triage-agent test on Claude Sonnet 5 (5-minute prompt cache, 80,000-token compaction trigger). Compaction summarizes a long conversation once its prompt reaches the trigger. Some arms started at low effort, then switched to the default effort and added a tool, two edits that break the cache.

**Step 1: ask what explains the lowest total.** The arm that made both edits on the first request after compaction cost $0.75 USD per session, under the $0.81 USD of the arm that changed nothing. Caching is not the reason, since their re-write costs differ by under $0.01 USD. The cheaper arm ran at low effort early on, and two no-change sessions compacted a second time near the end.

**Step 2: check that the arms are comparable.** First compactions fell at requests 21 to 25, and 16 of the 21 sessions compacted at request 22.

**Step 3: look at the uncertainty.** Editing mid-session cost $0.20 USD more than editing right after compaction, with a 95% confidence interval of $0.11 to $0.29 USD. The mid-session arm paid $0.23 USD per session in cache re-writes.

**Step 4: find the outliers.** One mid-session run cost only $0.82 USD after the model mis-called the search tool following compaction and got empty results. It is included in the arm's $0.95 USD average; without it the average is $0.98 USD.

**Step 5: compare a second metric.** Cache reads were 91% of prompt tokens for both the no-change and after-compaction arms, but 86% when the edits landed on the request that triggered compaction.

**Step 6: confirm quality.** The three August 24 arms each averaged 14.2 of 20 labels, and the August 25 triggering-request arm averaged 14.7.